**`stop_details` plus request ID: the support pair**

`stop_details` is one of the response fields to read when a Claude API request that used server-side fallback still ends in a refusal; `usage.iterations` is the other. It is also half of what support needs. When asking for help with server-side fallback, the beta (`server-side-fallback-2026-07-01`) that retries refused requests on another model, send the response's `stop_details` together with the request ID.